**Our vendor's docs say "RFC 7523 grant." Do I have to mint and refresh tokens myself before giving them to Claude Tag?**

No, Claude Tag performs the exchange. In the Claude Tag API (beta, available to Claude Enterprise organizations only), add a credential to your Bundle with `auth.type` set to `oauth2_jwt_bearer`. Claude Tag then signs a JSON Web Token (JWT) using RS256 and trades it for an access token in the way RFC 7523 describes. The resulting access token goes into the `Authorization` header of Claude's request. What you store in the credential is the RSA private key and the exchange settings, not a finished token. When a request matches the credential, any `Authorization` header that Claude itself sent is removed.